**Q: What fields does the object form of a Claude Code plugin dependency accept, and which are mandatory?**

There are three fields, and each value is a string:

- `name` is required. It's the dependency's plugin name exactly as it appears in its marketplace entry.
- `version` is a semantic-version range, which is how you set a constraint.
- `marketplace` names a different marketplace in which to resolve `name`. An allowlist controls these cross-marketplace dependencies.

```json
{ "name": "audit-logger", "version": "^2.0", "marketplace": "your-shared-marketplace" }
```

If you leave `marketplace` out, Claude Code looks for the dependency in the same marketplace as the plugin that declares it. Use this object form, rather than a plain string, whenever you want to restrict versions.